**Q: Our managed settings install a hook plugin for Claude Desktop on 3P, but some sessions begin without the hook firing. What did we miss?**

Check whether the `env` block of your Claude Code managed settings sets `CLAUDE_CODE_SYNC_PLUGIN_INSTALL`. Without it, a session can start without the plugin's hooks.

```json
"env": {
  "CLAUDE_CODE_SYNC_PLUGIN_INSTALL": "1"
}
```

With the variable set, each new task and each new Chat conversation clones the plugin's marketplace before its first reply, so keep the marketplace repository small. The variable doesn't cover a failed clone. In that case the session still continues without the plugin and its hooks, and nothing in the conversation reports it. A hook that has to run regardless belongs under the managed settings' `hooks` key.